A dog-walking company's developer wants head counts from group photos and worries about off-by-one answers. The Claude Cookbook vision best-practices notebook (May 8, 2024, Python, with the model set to `claude-opus-5-5`) shows that exact failure and a repair. Given a photo of 9 dogs and only the question "How many dogs are in this picture?", Claude answered 10.

The notebook then kept the image and rewrote the text block, assigning Claude a role and asking it to reason first:

```python
{
    "type": "text",
    "text": "You have perfect vision and pay great attention to detail which makes you an expert at counting objects in images. How many dogs are in this picture? Before providing the answer in <answer> tags, think step by step in <thinking> tags and analyze every part of the image.",
}
```

Claude scanned the photo from left to right inside `<thinking>` tags and gave the correct count, 9, inside `<answer>` tags.